An event planning tool receives messy briefs from organizers: a venue change, a budget worry, two speaker conflicts, and a vague "sort this out" in a single message. The developer wrote code that splits each brief into tidy single questions before sending them to Claude Opus 4.8, and the connections between the issues get lost.

Navigating ambiguity is an area where Claude Fable 5 improves on Claude Opus 4.8. It performs well when given complex, multithreaded requests, meaning several intertwined concerns at once, and asked to determine next steps. The developer can pass the whole brief to Claude Fable 5 and ask it to work out what should happen next. If it overplans on an ambiguous brief, a prompt line helps: "If you are weighing a choice, give a recommendation, not an exhaustive survey."